Claude Code admin settings, at https://claude.ai/admin-settings/claude-code, is where an Owner on a Team or Enterprise plan enables or disables Remote Control and cloud sessions for the whole organization. Remote Control has an additional per-device control, the `disableRemoteControl` setting. Cloud sessions have no per-device managed settings key.